# Troubleshooting: errors when continuing a mixed server and client tool turn

**Situation.** In the Claude API, Claude directly called a server tool (one that Anthropic runs, such as `web_fetch`) in the same group of parallel calls as a client tool (one that your code runs). The response held a `server_tool_use` block with no result, plus a client `tool_use` block. Its `stop_reason` was `tool_use`; a response with a client call waiting on you never reports `pause_turn`. The way forward is to send the response back followed by a new user message of client `tool_result` blocks. Two errors show that this user message was built incorrectly.

**Error 1: a 400 `invalid_request_error` about the server tool**

```text
`web_fetch` tool use with id `srvtoolu_01HxbWnMRmbWyMfUtJKC45rA` was found without a corresponding `web_fetch_tool_result` block
```

Something, such as a text block, was placed after the results. The API reads that extra block as a sign that the assistant turn has ended, so the server tool call is left unresolved.

**Error 2: the client tool error**

```text
`tool_use` ids were found without `tool_result` blocks immediately after: toolu_01PjgRJLbXrXEMZwDNYLnBqk. Each `tool_use` block must have a corresponding `tool_result` block in the next message.
```

This failure comes earlier than the first one and has three possible causes:

- Content was placed ahead of the results.
- Only some of the client `tool_use` IDs were answered.
- The message had no `tool_result` blocks at all.

**Fix for both.** Make the user message consist of `tool_result` blocks alone, one for each client `tool_use` block in the response, and keep the same `tools` array. If you have more to tell Claude, wait for the turn to complete and then send it in a separate user message.